Sofia wants Claude to run its web lookups from sandboxed code so that raw pages stay out of her conversation, but her tool list exposes search and fetch for direct use. The feature she needs is programmatic tool calling on the Messages API. The Claude Cookbook agentic search harness of June 25, 2026 enables it by making code execution the only directly callable tool and marking search and fetch as callable from it, in Python:

```python
TOOLS = [
    {"type": "code_execution_20260521", "name": "code_execution"},
    {
        "type": "web_search_20260318",
        "name": "web_search",
        "max_uses": 10_000,
        "allowed_callers": ["code_execution_20260521"],
        "response_inclusion": "excluded",
    },
    {
        "type": "web_fetch_20260318",
        "name": "web_fetch",
        "max_uses": 10_000,
        "max_content_tokens": 1_000_000,
        "allowed_callers": ["code_execution_20260521"],
        "response_inclusion": "excluded",
    },
]
```

`allowed_callers` names the code execution tool as the caller, and `"excluded"` keeps results out of the response. Sofia's API key needs access to all three server tools.